Re-running only the failures at a higher setting is how a cheaper first pass on long-horizon coding becomes a saving. A single pass at reduced effort (less thinking, tool calling and self-verification) gives up accuracy. Anthropic saw 62.7% in place of 77.8% on its internal agentic-coding benchmark, one attempt per task, and a gap of about 7 points on the SWE-bench Pro subset, two runs each, at about 59% of the cost per task. Those figures compare `medium` with the default `high` on Claude Sonnet 5.5.